**Recognizing a plugin suggestion in Claude Code**

A line such as `plugin suggestion: terraform-helpers@your-marketplace · /plugin`, shown before the user has sent anything, means the working directory matched the plugin's `cwd` signal; this is Claude Code's session-start notification. A message mid-session saying `Working with Terraform? Install the terraform-helpers plugin:`, followed by `/plugin install terraform-helpers@your-marketplace`, means one of the signals in the plugin's `relevance` block in `marketplace.json` matched. That second form sits under the spinner and is called the spinner tip.